The Brex integration for Claude, listed in the Claude marketplace for automating a company's finances, names ten tools:

- `get_card_by_id`
- `get_expense_policy`
- `get_reimbursement_payout_date`
- `get_user_by_id`
- `get_user_myself`
- `list_my_cards`
- `list_my_expenses`
- `list_my_limits`
- `list_users`
- `list_users_by_name_or_email`

Every name begins with either `get_` or `list_`, five with each prefix. Going by their names, the tools concern cards, expenses, limits, expense policy, reimbursements and users.